An accounting startup runs an invoice-reconciliation agent with Managed Agents on Amazon Bedrock, and wants it to put more work into messy supplier ledgers. Effort is the control for that: higher levels spend more tokens for more capability, across text, tool calls and thinking. In Managed Agents, the developer sets `effort` on the agent's model object, or in a session's model override. Left unset, a default level applies, and for some models it differs from the Messages API default.

Seventeen models support effort through Managed Agents on Amazon Bedrock:

- Claude Fable 5.2, 5.1 and 5
- Claude Mythos 5.2 and 5.1
- Claude Opus 5.6, 5.5, 5, 4.8, 4.7, 4.6 and 4.5
- Claude Sonnet 5.6, 5.5, 5 and 4.6
- Claude Haiku 5.5